**Q: I found something called mcp-integration in Anthropic's plugin-dev toolkit. What is it for, and when is it supposed to kick in?**

The mcp-integration skill (version 0.1.0) is one of seven skills in the plugin-dev toolkit, kept in the anthropics/claude-plugins-official GitHub repository. It gives guidance on integrating Model Context Protocol (MCP) servers into Claude Code plugins, so that a plugin can work with external tools and services.

Its description says to use it when a user asks to "add MCP server", "integrate MCP", "configure MCP in plugin", "use .mcp.json", "set up Model Context Protocol" or "connect external service". It also applies when the user mentions "${CLAUDE_PLUGIN_ROOT} with MCP" or discusses MCP server types (SSE, stdio, HTTP, WebSocket).